**Self-test: which Claude Managed Agents concept owns this?**

Claude Managed Agents, Anthropic's beta harness for running Claude as an autonomous agent, rests on four concepts: agent, environment, session and events. For each item, name the concept before reading the answer.

1. *A system prompt telling Claude to write terse commit messages.* **Agent.** The agent definition holds the model, system prompt, tools, MCP servers and skills.

2. *The choice to run on your own infrastructure.* **Environment.** An environment configures where sessions run. The options are an Anthropic-managed cloud sandbox, which is secure and comes with preinstalled packages and network access, or a self-hosted sandbox.

3. *Tuesday's job of fixing one failing build.* **Session.** A session is a running instance of an agent inside an environment, carrying out a specific task and generating outputs.

4. *A tool result arriving at your application.* **Events.** User turns, tool results and status updates are all events, the messages that pass between your application and the agent.

5. *The thing you create once and reuse by ID.* **Agent.** Many sessions can reference the same agent ID.

6. *The thing that needs two references to launch.* **Session.** It points to an agent and to an environment configuration.

7. *What travels over server-sent events (SSE).* **Events.** You send user messages as events, and the agent runs tools autonomously and streams the results back.

Finally, put the workflow in order. The answer is to create an agent, create an environment, start a session, send events and stream responses, and then steer or interrupt when the work needs a different direction.